**Q: New to this. When a player joins a Zoom Video SDK session from my Unity game, which setting holds the name shown for them, and where should that name come from?**

Use `VIDEO_SDK_USER_NAME`. The Zoom Plugin, a partner-built Claude plugin for planning, building and debugging Zoom integrations, describes this variable in its Video SDK Unity reference as the "Participant display name".

The reference says the value is taken from the game or app profile identity, so the name comes from the player's profile in your game. It is classed as a runtime value. `VIDEO_SDK_SESSION_NAME` shares that classification but identifies the session or topic instead of the participant.